**Q: We spent days tuning advisor instructions for our coding bot. Now we're starting a multistep literature-research pipeline on the Claude Messages API. Same effort again?**

Probably not. Research tasks typically need no additional prompting for the advisor tool, the beta feature (header `advisor-tool-2026-03-01`) through which your main executor model consults a stronger advisor model during generation. The tool arrives with its own description, and that text already nudges the executor toward two moments: near the start of a complex task, and whenever it hits difficulty. For research work that is usually enough, so begin by adding the tool and nothing else. Your coding experience was different because coding is a domain where an unsteered executor tends to under-call the advisor, which is why a suggested system prompt exists for it.